# Self-check exercises on adopting Claude Fable 5.2

**Exercise 1.** A batch of requests uses 5 million input tokens and 2 million output tokens, with no caching. Compare the cost on Claude Fable 5.1 and Claude Fable 5.2.

*Answer.* Claude Fable 5.1 charges $10 USD per million input tokens and $50 USD per million output tokens, giving $50 + $100 = $150. Claude Fable 5.2 charges $8 USD and $40 USD, giving $40 + $80 = $120.

**Exercise 2.** A product built on the Claude Agent SDK moves to Claude Fable 5.2. What must it do about the prefix check, which catches edits to earlier turns?

*Answer.* Nothing, provided the SDK manages the conversation history. The same holds for Claude Code, claude.ai and Claude Managed Agents. Code that assembles `messages` itself does need a review for changes to the system prompt, tools or history between requests.

**Exercise 3.** A classifier refusal fallback moves a conversation from Claude Fable 5.2 to another model. Does the request fail?

*Answer.* No. The API removes the thinking blocks the new model can't read and doesn't bill those input tokens. Lacking that reasoning, the first turn after the switch can be costlier and slower. Router switches and client-side retries behave alike.

**Exercise 4.** A request to Claude Fable 5.2 on the Claude API includes a `tools` entry of type `computer_20251124`. What happens?

*Answer.* It returns a 400 error. Declare `computer_toolset_20260801` without a `name`, display dimensions or beta header, and update the agent loop. Only Amazon Bedrock differs: Claude Fable 5.2 and Claude Mythos 5.2 accept the earlier tool there, and InvokeModel requests put `computer-use-2025-11-24` in the body's `anthropic_beta` array.